Messages from a user's own addresses can reach a Claude Code session with no pairing step when the channel reads those addresses from the Messages database as it starts. Anyone else is admitted only after being added by handle. This is how the iMessage channel handles sender gating, in contrast to the Telegram and Discord channels, whose allowlists begin with pairing. All three belong to the research preview of Claude Code channels, a feature that Team and Enterprise organizations must turn on explicitly.